**Keeping a roster current as staff come and go**

Every Monday, Jonah at a car leasing company updates the roster of a sales group in Zoom by adding new hires and taking off people who have transferred. He would like a script to do it.

The Zoom Revenue Accelerator API manages team members at one path, with the team's identifier in place of `{teamId}`:

```
GET    /zra/team/{teamId}/team_members   ListTeamMembers
POST   /zra/team/{teamId}/team_members   AssignTeamMembers
DELETE /zra/team/{teamId}/team_members   UnassignTeamMembers
```

His script can list members with GET, assign new hires with POST and unassign transfers with DELETE, all on `https://api.zoom.us/v2`. Managers use a different path, ending in `team_managers`. These operations are in the Revenue Accelerator reference of the Zoom plugin in `anthropics/knowledge-work-plugins`, which notes that scopes are set per operation and should be checked on API Hub first.